To assign the cost code `CC-1042` to a Claude Enterprise project from an internal system, send a JSON body whose `tags` object pairs the tag name with the value. Two headers accompany it: `anthropic-version: 2026-10-21` and the beta header `anthropic-beta: ce-project-tags-2026-10-09`. The request goes to the project tags endpoint of the Admin API, which is in beta, so its path and names may change:

```
POST /v1/organizations/apps/projects/claude_proj_.../tags
anthropic-version: 2026-10-21
anthropic-beta: ce-project-tags-2026-10-09

{"tags": {"cost_code": "CC-1042"}}
```